**Rewriting a C# service in Go. It calls Claude Platform on AWS. How do the client settings translate?**

In C#, the client is `AnthropicAwsClient`, configured through properties on `AwsClientOptions` and installed like this:

```bash
dotnet add package Anthropic.Aws
```

In Go, you create the client with `anthropicaws.NewClient()` after fetching the package:

```bash
go get github.com/anthropics/anthropic-sdk-go/v2/aws
```

The settings map one to one, and the only change is capitalization:

| C# `AwsClientOptions` | Go |
| --- | --- |
| `ApiKey` | `APIKey` |
| `AwsAccessKey` | `AWSAccessKey` |
| `AwsSecretAccessKey` | `AWSSecretAccessKey` |
| `AwsProfile` | `AWSProfile` |
| `AwsRegion` | `AWSRegion` |

Go capitalizes the API and AWS acronyms in full. The Claude Platform on AWS client is in beta in both languages.